# Device or drug: comparing the two intake lists

The Clinical Trial Initialization Skill, part of the clinical-trial-protocol skill in Anthropic's `anthropics/healthcare` GitHub repository, branches early. In Step 1, Claude is directed to ask whether the protocol is for a "Medical Device" (option 1) or a "Drug/Pharmaceutical" (option 2). The answer selects one of two lists of five items that Step 2 requests from the user.

| Item | Device intervention | Drug intervention |
|---|---|---|
| 1 | Device Name: official or working name | Drug Name: official or working name of the pharmaceutical or biologic |
| 2 | Device Description: what the device is and how it works, in 2-3 technical sentences | Drug Description: mechanism of action, formulation and route of administration, in 2-3 sentences |
| 3 | Intended Use: the medical indication, condition or procedure | Indication: the condition or disease to be treated |
| 4 | Target Population: who will use or benefit, such as patients, specific age groups or disease stage | Target Population: age, disease stage, prior treatments and similar traits |
| 5 | Special Considerations: unique features, novel technology or clinical concerns | Special Considerations: known safety concerns, prior clinical data, mechanism insights |

Both lists accept a working name in place of an official one, and both keep the description to two or three sentences. They differ most visibly in the third item, which is labeled "Intended Use" for a device and can name a procedure, whereas for a drug it is labeled "Indication" and names a condition or disease. Prior treatments appear among the population details only on the drug side, and novel technology appears among the special considerations only on the device side.